Caroline is splitting the policy research staff into a workspace of their own. Several of them mention that they haven't yet brought anything over from the web version of Claude they used before, and they want to be sure the move won't leave them stuck.

This belongs on the setup checklist for a new organization in Claude for Government. An organization is a workspace with its own users, seats, spend caps and product settings. If the people in a newly added organization still need to import from Claude for Government Web, the tenant administrator should check that the import is enabled in the new organization. Caroline makes that check alongside the other preparations: a routing rule on the Identity and access page, seats for the organization and, if she wants a spending limit, a spend cap on the Billing page.